**Q: Which Agent Sandbox controller versions go with the `cma-sandboxes` chart? Can I just bump it like any other cluster component?**

The `cma-sandboxes` Helm chart, which installs Claude Managed Agents sandboxes on Kubernetes, works with upstream Agent Sandbox release v1.0.1 and with the Agent Sandbox add-on of GKE 1.35, 1.36 and 1.37.

A version bump deserves more care than a routine update. The controller creates every sandbox pod in the cluster, in every namespace, so treat a new version as a change to the sandbox boundary. Before moving, compare its ClusterRoles and bindings with the ones you run, read its release notes, and try it first on a cluster that serves no sessions.